Amara builds the admin screen for a design agency. For each ask to raise a spending cap, the screen should show the people attached to it by name and email, and she hopes one display component can serve every person shown.

She reads the data from Get Spend Limit Increase Request, a beta organization endpoint of the Claude API. In its example response, the `actor` and `resolved_by` objects share one shape:

```json
{
  "deleted": true,
  "email_address": "email_address",
  "name": "name",
  "type": "user_actor",
  "user_id": "user_01WxYzAbCdEfGhJkMnPqRsTu"
}
```

Both have `type` `"user_actor"`, along with `user_id`, `email_address`, `name` and `deleted`. The `deleted` field is a boolean, unlike the other four, which are strings. A component written for these five fields renders both objects as the example shows them.